**Producing only the manifest or only the consent link**

A property group splits its IT duties: Dana prepares Office add-ins, and a colleague grants approvals for the Microsoft tenant. Dana has been editing the add-in's XML configuration by hand and assembling an approval link herself for Claude in Excel, which connects through the company's LLM gateway.

The `claude-for-msft-365-install` plugin, which deploys the Claude for M365 add-in on third-party platforms, has a slash command for each job. From inside Claude, this one generates a customized add-in manifest XML:

```
/claude-for-msft-365-install:manifest
```

This one generates the Azure admin-consent URL for the add-in's app registration, which Dana can pass to her colleague:

```
/claude-for-msft-365-install:consent
```

Both become available once the plugin is installed, alongside the full interactive wizard, `/claude-for-msft-365-install:setup`.